**Q: I've written plenty of quarterly notes, and every shop has its house style. What wording rules does Anthropic's earnings-analysis skill set for clarity?**

The writing style checklist of the earnings-analysis skill, in the earnings-reviewer plugin of anthropics/financial-services, has five items under "Clarity & Directness". An earnings update should lead with numbers, so "Revenue grew 15% to $1.2B" is preferred to "Strong revenue". It should write "vs." and not "versus". The text should be direct and concise throughout. The focus belongs on what is new, not on rehashing company basics. Vague language is to be avoided, and the checklist's example of it is "strong performance" without quantification.